Every morning a chat bot at a game studio announces the Claude add-ons that appeared overnight. The developer stores the time of each run and asks only for items created later. One day someone points out an add-on that the bot never announced.

The bot calls `GET /v1/organizations/plugins` in the Plugins API for Claude Enterprise organizations, and its weak spot is the `created_at[gt]` filter. A plugin might join the list carrying a `created_at` that is earlier than the previous listing, and a time cutoff then hides it.

Comparing IDs is the dependable method. Fetch the full list, collect each `id`, and treat any that was missing last time as new. With the Python SDK:

```python
client = anthropic.Anthropic()

current_ids = {plugin.id for plugin in client.organization.plugins.list()}
new_ids = current_ids - previous_ids
```

Here `previous_ids` is the set that the bot saved on its last run.